An engineering director is running an agent-building offsite for a mixed group: an executive assistant, a help desk lead, an on-call engineer, an account manager and a founder with an idea of his own. She wants each person to practice on familiar work.

The Agent SDK Workshop (anthropics/agent-sdk-workshop), built on the Claude Agent SDK for Python, offers six use-case exercises called breakouts:

- `00-warmup`: the guided demo's briefing task, assembled the breakout way.
- `chief-of-staff`: board meeting prep, email drafting and exec briefings.
- `customer-support`: ticket triage with responses grounded in a knowledge base (KB).
- `sre-agent`: incident investigation that correlates deploys, metrics and runbooks.
- `account-intelligence`: a pre-renewal account review that surfaces hidden churn risks.
- `freeform`: a blank canvas for your own use case.

The five attendees map onto the last five breakouts in order. The account manager, for instance, runs `./workshop breakout account-intelligence`.